Months ago, the editor-developer of a neighborhood newsletter set up a terminal tool to have Claude tighten headlines. Returning to the laptop now, she isn't sure the tool is still there, and she wants the copy refreshed before the next issue. She searches for some special upgrade procedure.

The tool is the `ant` CLI, which gives terminal access to the Claude API, and both questions have short answers. This command checks the installation:

```bash
ant --version
```

Because she originally installed `ant` with curl, updating means running that same install command a second time:

```bash
curl -fsSL https://platform.claude.com/install/ant.sh | sh
```

This update method applies to curl installations, the route available on macOS, Linux and WSL. After the rerun she can type `ant --version` once more to check the installation before going back to her headlines.